**Which pairing applies to a one-to-one DM with Claude**

When someone in a Slack Enterprise Grid sends Claude a one-to-one direct message, Claude Tag goes by how that sender's home workspace is paired, meaning its link to a Claude organization. Senders across a Grid have different home workspaces, so pairing just one of them does not cover DMs from the rest. An organization that wants DMs covered from all the Grid's workspaces needs the Grid-wide pairing, created with the `enterprise_` code.